Async tools in Claude Managed Agents (beta) place a requirement on your client: it has to answer each tool call that waits on you when that call's event arrives. A call waits on you while it needs a confirmation or a result from your application or, in a self-hosted sandbox, from your worker. An existing client might need an update to meet this requirement.